Looking up the dependencies of a PagerDuty service starts with knowing which kind of service it is, because the API has a separate path for each kind. According to the pagerduty-api skill in Anthropic's claude-tag-plugins repository, a technical service's dependencies come from `GET /service_dependencies/technical_services/{id}`, and those of a business service come from `GET /service_dependencies/business_services/{id}`.